The operations lead at a marketing agency learns that an account manager has hooked a personal AI agent up to several of the agency's tools at once, without asking anyone. She wonders whether this deserves attention ahead of more exotic threats. According to Jason Clinton, Anthropic's Deputy CISO, it probably does. His CISO guide to agentic AI says that for many organizations, the most likely threat vector for agentic systems is a data leak enabled by connecting disparate systems through personal agents with insufficient oversight. The guide lists this alongside prompt injection as an internal risk and notes that there are many concerns beyond those two. Clinton also observes that somewhere in the reader's organization, an employee has already connected an agent to something without telling security.